**We're swapping in a fresh memory store this afternoon. A dream in Claude Managed Agents is still reading the old one, but it was created hours ago, so archiving the old store now is harmless, correct?**

No, wait until it finishes. A dream (research preview) is an asynchronous job that rebuilds a memory store from that store plus past sessions. Archiving or deleting the input store while the dream is `pending` or `running` makes it fail with `error.type` `input_memory_store_unavailable`. Deleting one of its input sessions produces `input_session_unavailable`.

Don't rely on a 400 to stop you. That guard rejects archiving the active dream itself and does not extend to its stores. Leave the store and the sessions where they are until `status` is `completed`, `failed` or `canceled`.